Kenji has pulled a company's quarterly fundamentals, competitor figures and customer list into Claude. He suspects one division is carrying the business and wants to test that before writing an investment memo.

The Analyze phase of Claude's investment memo workflow covers this. For Microsoft, the prompt reads:

```
Analyze the trends in Microsoft's cloud segment growth versus overall company growth. Calculate the free cash flow conversion rate and compare margins to the prior year. Also compare Microsoft's revenue growth and margins against the competitors we identified to assess relative performance. Identify any notable changes in segment mix and flag any customer concentration risks from the business relationships data.
```

The analysis reveals whether the segment is becoming a larger portion of the business, how efficiently earnings convert to cash, and whether profitability is improving or declining. Kenji substitutes his own company and segment.